**Approved overall, inactive in one feature**

Seeing an `active` customer with an inactive feature fits how Enterprise Frontier Safeguards (EFS) works on Claude Platform. For a customer the platform marked, the four features may need up to a few minutes after Anthropic's approval, although seconds is typical. A feature can also switch to `inactive` without the overall approval changing. The four are `cmek`, `storage`, `data_retention_exemption`, and `human_review_exemption`, each with a separate `status` on the user profile. The overall value that can stay `active` is `programs.efs.status`, or `Programs.Efs.Status` in C# and Go.